To send Claude a first question from Python, install the Anthropic Python SDK, write a short script, and run it. The Claude API quickstart names the script `quickstart.py` and uses these commands to install and execute:

```bash
pip install anthropic
python quickstart.py
```

Inside the script, import `anthropic`, build a client, and submit one user message to `claude-opus-5-6` with `max_tokens` set to 1000. The method that carries the request is `client.messages.create`:

```python
import anthropic

client = anthropic.Anthropic()
message = client.messages.create(
    model="claude-opus-5-6",
    max_tokens=1000,
    messages=[{"role": "user", "content": "Name three renewable energy sources."}],
)
```